**The Workflow tool in Claude Code**

The `Workflow` tool is what Claude calls to launch a dynamic workflow in Claude Code. Claude first writes a complete JavaScript orchestration script tailored to the task, then passes that script to the tool. The runtime executes the script in the background, spawning subagents in parallel or in stages and keeping their results in script variables. Dynamic workflows require Claude Code v2.1.154 or later. From the Python Agent SDK, add `"Workflow"` to `allowed_tools` and ask for a workflow in plain words, such as "use a workflow to…".